**Maven can't download anything since we enabled the egress gateway on self-hosted Claude Managed Agents. I figured the gateway caught all traffic automatically. Doesn't it?**

It doesn't. Sandboxes locate the gateway by way of `HTTPS_PROXY` and related variables, so a program has to read those variables to use it. Java tools like Maven and Gradle don't read them.

Once the gateway is on, it is the only route from a sandbox to the internet. A program that disregards the proxy variables therefore has no path out and reaches nothing at all. This is a separate problem from the allowed list in `egress.allowed_hostnames`, where an unlisted host produces a `403` error from the gateway.